**Q: We're a research group wanting to run computer vision on meeting video. Am I right that the raw-frame route in Zoom's Windows Meeting SDK is the one meant for us?**

Yes. The Meeting SDK (Windows) skill in the partner-built Zoom plugin of the anthropics/knowledge-work-plugins repository lists research and computer vision among the best fits for the self-rendered approach, in which `IZoomSDKRenderer` plus raw data delivers YUV420 frames per participant for your app to render. The same list includes custom rendering engines, video processing and effects, multi-window layouts, recording with overlays, and streaming applications. The alternative, SDK-rendered video through `ICustomizedVideoContainer`, gives no access to raw video frames.